To give a skill a new version through the Claude API, a developer sends a POST request to the versions path under that skill. The skill is named by putting its identifier in the `skill_id` path parameter, between `/v1/skills/` and `/versions`.

```
POST /v1/skills/{skill_id}/versions
```

A GET request to the same path lists versions instead, so the method decides what happens. The POST operation is named Create Skill Version.